**General streaming docs apply to every model, right? Including the bits about strict tools?**

*Been streaming from the Claude API for ages. Just added `strict: true` to a tool on Claude Opus 4.8 and went back to "Streaming messages" for details.*

Not those bits. "Streaming messages" and "Fine-grained tool streaming" each carry notes about strict tool inputs, meaning the arguments Claude sends to a tool defined with `strict: true`. Those notes describe only models later than Claude 5.5. Claude Opus 4.8 is numbered below 5.5, so they don't tell you how it behaves. The same goes for Claude Mythos Preview and any other model at version 5.5 or lower.

For timing tool execution on Claude Opus 4.8, rely on the warning in Strict tool use about when to run tool calls, which applies to all models.